**Moving a Skills-based app from Claude Platform on AWS to Claude Models on Google Cloud (Anthropic managed). We use CloudTrail for auditing today. What's the counterpart, and any gaps?**

On Claude Platform on AWS, Skills API requests are audited through AWS CloudTrail data events. The counterpart on Claude Models on Google Cloud (Anthropic managed) is Data Access logs in Cloud Audit Logs. In both cases the logs belong to the cloud provider and you have to turn them on.

There is one gap to plan for on Google Cloud: Data Access logs can miss actions taken in the Claude Console. To capture those, turn on the Compliance API and read its Activity Feed, which records the creation and deletion of Skills and Skill versions. Do that before the move, since operations that occur while the Compliance API is off are not recorded and cannot be recovered.